Setting `type` to `custom` in a Claude Messages API Skill entry selects an Agent Skill that was uploaded through the Skills API, which is also where it is managed. The Skill, a folder of instructions, scripts, and resources, is private to the developer's workspace. Its `skill_id` is generated. A Python request refers to it this way and still needs code execution:

```python
container={
    "skills": [{"type": "custom", "skill_id": "skill_01AbCdEfGhIjKlMnOpQrStUv"}]
},
tools=[{"type": "code_execution_20250825", "name": "code_execution"}],
```